Files on a person's own computer and pages from sites where they are logged in can end up in front of other readers when a session link is sent. If Claude read a local file during the session, even one outside the starting folder, its contents are visible. If Claude opened a page through the Claude in Chrome extension, its text and screenshots are visible. These extra exposures come with sharing a Claude Code Remote Control session.